To carry on in a new Anthropic organization with a resource that state still ties to the old one, a user runs `terraform state rm` and afterwards creates or imports that resource in the new organization. To carry on in the old one, restoring its credentials and `organization_id` is enough. Either route clears the Anthropic Terraform provider error "Resource belongs to another organization".